"Where does the bill actually say that?" Lobbyists type this into the feedback form of a legislation tracker almost daily. The app shows Claude-written digests of state bills, and its developer has been answering by pasting section numbers into replies by hand.

Readers of legal summaries need a way to check each point. Claude can be prompted to include citations for the legal points a summary references, which makes the summarized information easier for legal professionals to review and verify.

The place to learn more is the Citations recipe in the Claude Cookbook, found at https://platform.claude.com/cookbook/misc-using-citations. It offers guidance on how to ensure the accuracy and explainability of information. The developer can work through it, then revise the digest prompt so that it asks for a citation beside every legal point instead of leaving that work to the support inbox.